Marcus leads a platform team with two small annoyances. His dashboard counts the lines of code from the team's Claude Code sessions but cannot say which model was involved. And when he looks for a linting add-on in the company's plugin catalog, he scrolls through the whole list by hand.

Claude Code 2.1.172 (June 10, 2026) addressed both. It added a `model` attribute to the OTEL (OpenTelemetry) metric `claude_code.lines_of_code.count`, so Marcus can group that count by `model` in his dashboard.

The same release added a search bar for browsing a marketplace's plugins, a marketplace being the catalog that plugins are installed from. He runs `/plugin`, opens the marketplace and types into the search bar instead of scrolling. Both additions arrived in 2.1.172, and `claude --version` shows what each machine has installed.